**FAQ: Doubting Your Eval Results Before Tuning a Claude App**

These questions come up before round 1 of `/claude-api hillclimb`, the workflow that improves a Claude-powered app through repeated edits scored on a fixed eval.

**How do I know my eval is sensitive enough?**
Take the baseline at the rep count it actually uses and compare three values. The noise floor on your target metric is the half-width of the paired-difference confidence interval at the current n cases × R reps. The headroom is the ceiling minus the baseline. The third value is the smallest improvement you would act on.

**What if the noise floor is the larger number?**
Exceeding either of the other two values is enough to block the climb: no change, however good, can show up as a real in-scope win. Add reps, add cases or move to a finer-grained metric, and do so before the loop begins instead of discovering the problem five rounds in.

**My agent scores as if its new tool were absent. Is the task too hard for the model?**
Hold that conclusion. When results suggest that a tool, memory store or similar mechanism has no effect, inspect the wiring first. A mechanism that was never connected would produce the same picture.

**The score came back far better than I hoped. Can I report it?**
Not yet. A number that seems too good to be true counts as a measurement bug until a manual cross-check clears it. Schedule that cross-check as a regular step in the process so that catching such a bug does not depend on luck.